# Code review: a sandbox configuration that leaks (Python Agent SDK)

A pull request for a build agent on macOS, written with the Claude Agent SDK for Python, proposed these options:

```python
options = ClaudeAgentOptions(
    permission_mode="bypassPermissions",
    sandbox={
        "enabled": True,
        "allowUnsandboxedCommands": True,
        "network": {
            "allowManagedDomainsOnly": True,
            "allowUnixSockets": ["/var/run/docker.sock"],
        },
        "ignoreViolations": {"*": ["/etc/hosts"]},
    },
)
```

**Blocking: `bypassPermissions` with `allowUnsandboxedCommands`.** Together, these two let the model run commands outside the sandbox on its own, with no approval prompts, except for the actions that no mode auto-approves. In effect the model can leave sandbox isolation silently. Please change the permission mode or set `allowUnsandboxedCommands` to `False`.

**Blocking: the Docker socket.** `allowUnixSockets` is a macOS-only list of socket paths that sandboxed processes may use, and it is empty by default. Listing `/var/run/docker.sock` effectively grants full host system access through the Docker API, which bypasses the isolation. Remove it unless it is strictly necessary. Switching to `allowAllUnixSockets` would widen the exposure, since that flag allows every Unix socket, plus VM sockets (`AF_VSOCK`) on Linux.

**No effect: `allowManagedDomainsOnly`.** This `bool` (default `False`) does nothing when passed through SDK options. It works only in managed settings, where it makes Claude Code ignore `allowedDomains` and `WebFetch(domain:...)` allow rules that come from non-managed settings sources. Delete the line so that nobody assumes it restricts anything.

**Question: `ignoreViolations`.** If the goal was to let commands access `/etc/hosts`, this entry won't achieve it. The key `*` matches every command, and the value hides violation lines mentioning `/etc/hosts` from the violation report. The matching access is still blocked.